Budget planning for a museum audio-guide assistant has stalled on one cell of a spreadsheet: what changes in price if the app moves from Claude Sonnet 5 to Claude Sonnet 5.5? Every visitor question carries the same long exhibit catalog in front of it.

Only one line changes. Claude Sonnet 5.5 charges the same as Claude Sonnet 5 for everything except cache reads, which cost half as much. A cache read is repeated prompt content served through prompt caching. On Sonnet 5.5 it costs $0.10 USD per million tokens, against the model's launch price of $0.20 USD. Cache-read prices differ by model, so this figure should not be copied into rows for other models.

The developer should turn on prompt caching for the catalog, update the cache-read rate, and test on real questions, because a newer model can raise or lower cost per task.